**Worked example: carrying one version number through a self-hosted Claude Managed Agents install**

Suppose the release archive for self-hosted Claude Managed Agents has `1.2.3` after the `v` in its name, and the Kubernetes nodes are `linux/amd64`. That version is used as the image tag and again in the Helm values.

From the extracted archive's top directory, set the variables and build the server, dispatcher and sandbox images:

```bash
REGISTRY=us-docker.pkg.dev/my-project/cma
TAG=1.2.3
PLATFORM=linux/amd64

docker buildx build --platform "$PLATFORM" -f kubernetes/server/Dockerfile -t "$REGISTRY/cma-server-image:$TAG" --push .
docker buildx build --platform "$PLATFORM" -f kubernetes/dispatcher/Dockerfile -t "$REGISTRY/cma-dispatcher:$TAG" --push .
docker buildx build --platform "$PLATFORM" -t "$REGISTRY/cma-sandbox:$TAG" --push kubernetes/sandbox
```

Both Helm charts, `cma-server` and `cma-sandboxes`, look for images whose tag is the release version.

Next, write `cma-server-values.yaml` for the server chart. The registry matches `REGISTRY`, and the top-level `release` matches `TAG`:

```yaml
release: 1.2.3
earlierNames: false   # a new install
image:
  registry: us-docker.pkg.dev/my-project/cma
database:
  url: host=10.20.0.5 port=5432 user=cma_server dbname=cma_server sslmode=require require_auth=scram-sha-256
environments:
  - name: default
    namespace: cma
```

Substitute your own database address, and drop `require_auth` if the database doesn't store passwords as SCRAM. Omitting `release` would not break the install, but the chart would then refuse every later `helm upgrade`, including one that changes a single setting.

With the database, the namespaces `cma-server` and `cma`, the server's Secrets and the dispatcher's certificate in place, install the chart:

```bash
helm install cma-server kubernetes/server/chart --namespace cma-server -f cma-server-values.yaml --wait
kubectl -n cma-server logs job/cma-server-environment-default
```

A single line beginning `filled Secret cma/cma-environment` shows that the environment `default` exists and that its key is stored in the Secret `cma-environment` in `cma`.